Citations in Claude's legal summaries are obtained through prompting: Claude can be instructed to include accurate citations for every legal point that the summary references. With those citations in place, legal professionals have an easier time reviewing the summary and verifying what it says. This matters because proper attribution and citation are crucial both for a summary's credibility and for compliance with legal standards.